A frontend developer wants to draw the work inside a session of Claude Managed Agents on Amazon Bedrock as an indented tree. So far she has guessed the root by picking whichever execution thread has the earliest timestamp, and she has no way to place the others.

The session thread object in the beta Managed Agents API on Amazon Bedrock has a field for this. `parent_thread_id` holds the ID of the parent thread that spawned the thread. For the session's primary thread it is null:

```json
{
  "id": "sthr_011CZkZVWa6oJjw1rgXZpnBt",
  "parent_thread_id": null,
  "type": "session_thread"
}
```

That shortened object is a primary thread, so it becomes the root of her tree. Each child thread goes under the thread whose `id` equals its `parent_thread_id`. The Archive Session Thread response includes the field too.